**Q: Zoom Windows SDK build is full of errors. Quick list of things to check?**

A: The Zoom plugin in Anthropic's knowledge-work-plugins repository has a nine-item checklist in its Windows build-errors guide:

- `<windows.h>` is the first include.
- `<cstdint>` follows `<windows.h>` in all headers.
- `<cstdint>` comes before any SDK header.
- `meeting_audio_interface.h` is included before `meeting_participants_ctrl_interface.h`.
- `zoom_sdk_raw_data_def.h` is included for raw data delegates.
- All pure virtual methods (those marked `= 0` in the SDK headers) are implemented.
- `WIN32` is defined in the preprocessor definitions.
- Method signatures match the SDK interface exactly, including `const`.
- Conditional methods under `#if defined(WIN32)` are handled correctly.

The first five items concern includes, and the last four concern how your classes and project settings line up with the SDK interfaces.